Three import lines head a Java file that builds a limited-networking cloud environment for Claude Managed Agents (beta), one for the request parameters, one for the cloud config and one for the networking settings:

```java
import com.anthropic.models.beta.environments.EnvironmentCreateParams;
import com.anthropic.models.beta.environments.BetaCloudConfigParams;
import com.anthropic.models.beta.environments.BetaLimitedNetworkParams;
```

Only the class name differs between the lines. `EnvironmentCreateParams` has no `Beta` prefix, yet it sits beside the other two. The Anthropic Java SDK package holding the whole group is `com.anthropic.models.beta.environments`.